Examples from inside Anthropic are available to anyone curious how the company's own teams work with AI agents. They illustrate a broader change, in which work with AI shifts from a single-player activity to a multiplayer one. On Claude Academy, the piece with these examples sits in the human-agent teams collection and is called "Lessons from Anthropic on building effective human-agent teams".